**Using the coding agent from a command line**

A freelance backend developer spends most of the day typing commands. He has read that Warp builds cloud software factories, which are orchestrated groups of specialized agents that automate engineering workflows. What he wants to know is whether Warp's coding agent can be reached anywhere closer to the way he works.

It can. Warp's Claude Marketplace listing says that "Warp’s coding agent harness is also available through its AI-native terminal and Agent CLI." A harness is the software that runs an agent, and CLI stands for command-line interface. That gives him two further routes to the same harness: Warp's AI-native terminal and Warp's Agent CLI. The word "also" matters here, because these two routes come in addition to Warp's platform for building and running cloud software factories.